**Why doesn't the oversized-image error tell me which image failed?**

*I pass several images by URL to the Claude Messages API, each with `"transformations": {"oversized_image": "error"}`. The rejection lists dimensions but no location. A teammate's error began with `messages.0.content.0`.*

Your teammate was sending embedded base64 data, the only source type whose error names the block's position. Images referenced by URL or by file ID can be checked only after the API has fetched their bytes. If one of them would need resizing, the rejection uses the same wording but drops that leading position, so it doesn't single out the offending image. Embed the images as base64 when you need the error to point at a specific block.